# Scenario walkthrough: three turns with early start enabled

A Python agent on `claude-opus-5-6` uses the beta browser toolset in Anthropic's SDK. Its developer passes `stream=True` and `run_tools_eagerly=True` to the tool runner, the SDK component that drives the agentic loop. In TypeScript the options would be `stream: true` and `runToolsEagerly: true`. This enables early start, so calls may begin mid-stream, whereas the default is to run them after the response ends. Each loop iteration now receives a stream in place of a message. The three turns below are hypothetical.

**Turn one.** The response contains `navigate`, then `screenshot`. The configured checks come first, as they do without early start: URL policy, file policy and the `confirm` callable. Here `confirm` fires while the response is still arriving. The two calls execute singly and in written order.

**Turn two.** The response contains `left_click`, then `get_page_text`. The driver, which operates the browser, cannot complete the click and raises `ToolError`. Claude receives the message as an error result, and the run continues. The failure does stop the toolset's later calls in that turn, so `get_page_text` is not run. An ordinary exception other than `ToolsetUsageError` would also have left the run alive, with text in the form `ClassName: message` (`Error: message` in TypeScript).

**Turn three.** Another `left_click` starts, and the response then hits `max_tokens`. The click cannot be recalled. It happens in the browser, yet Claude never reads what it returned. The outcome would match if the developer's loop had broken out early after the call began. The same holds for calls from the computer toolset, which also supports early start.